**Which Claude model knows about late summer 2026?**

*My app answers questions on library releases from August and September 2026. Which models have those months inside their knowledge range?*

Compare the reliable knowledge cutoff, the date through which a model's knowledge is most extensive and reliable. Two models reach past your window: Claude Opus 5.6 and Claude Sonnet 5.6 both have a cutoff of October 2026.

Three others stop earlier. Claude Fable 5.2, Claude Haiku 5.5 and the legacy Claude Opus 5.5 each have a June 2026 cutoff, so August and September fall after it. Release dates can mislead here: Claude Opus 5.5 came out on September 22, 2026, yet its cutoff is still June 2026.